A freelance data engineer sends all of her Claude Code telemetry to one local collector over gRPC. She now wants the numeric usage data to go to a separate HTTP address without disturbing her event logs.

Claude Code's OpenTelemetry setup has per-signal variables for this. When she sets an endpoint or protocol variable for one signal, Claude Code uses it in place of the generic variable for that signal:

```bash
export OTEL_EXPORTER_OTLP_PROTOCOL=grpc
export OTEL_EXPORTER_OTLP_ENDPOINT=http://localhost:4317
export OTEL_EXPORTER_OTLP_METRICS_PROTOCOL=http/protobuf
export OTEL_EXPORTER_OTLP_METRICS_ENDPOINT=http://localhost:4318/v1/metrics
```

Metrics follow the last two lines, and logs keep using the first two. On a client's machine with managed settings, the result can differ: v2.1.217 or later removes conflicting developer-set variables at startup. A managed `OTEL_EXPORTER_OTLP_ENDPOINT`, for instance, removes her metrics endpoint.